Two weeks ago, a toy store owner started carrying a new line of puzzles, and he asks when they will sell out. A tidy date would be easy to produce, but the inventory-planner skill in Anthropic's small-business plugin forbids it. The skill tells Claude not to invent a velocity (units sold per day), a lead time or a stockout date.

Items with too little history are reported by SKU, the item's stock code, rather than smoothed over. New items with two weeks of history, like the puzzles, and items whose sales were interrupted are flagged as "not enough history," by name. They appear in their own group on the buy list. If the owner never supplied a lead time for the puzzle vendor, the skill has Claude ask for it once and remember it instead of making one up.